The gateway team at an insurance broker needs two weeks to fix their LLM gateway, and meanwhile every Auto mode turn fails for staff on Claude Desktop on third-party (3P). Priya, who manages the desktop configuration, wants a setting that stops the failures in the meantime.

The turns fail because the gateway, or the provider behind it, rejects requests that ask for the provider's Auto mode review. Priya can turn off server-side Auto mode checks by setting `inferenceGatewayAutoModeServerChecks` to `false`. This is a stopgap until the gateway meets the review's requirements, and it has a limit: it works only until the built-in safety check ends. For a measure that holds after that point, she turns off both **Allow Auto mode** (`autoModeEnabled`) and **Server-side Auto mode checks**, then has users quit and reopen Claude Desktop.